During code review at a parking-garage operator, a pull request upgrades the `anthropic` Python SDK from 0.x to 1.x but touches only half of a line that sends binary data through the client's low-level `post` method. The reviewer has to spot the missing half.

Two things change on such a call. The payload moves from `body=` to `content=`, because 1.x always JSON-serialises `body=` and raw bytes must bypass that. The response class given to `cast_to` moves from `httpx` to `httpx2`, since 1.x replaced its HTTP layer with `httpx2`, the maintained fork of `httpx`.

```python
# 0.x
client.post("/v1/example", body=b"raw payload", cast_to=httpx.Response)

# 1.x
client.post("/v1/example", content=b"raw payload", cast_to=httpx2.Response)
```

A version that fixes the argument but still names `httpx.Response`, or the reverse, is only partly migrated.